**Q: I've always thought of dedicated tools in a Claude agent harness as purely a security measure. If security isn't my concern, there's no point in them, right?**

That belief leaves out two uses that Anthropic's April 2, 2026 article on agent harness design describes. One is UX, when an action has to be presented to a user. A dedicated tool, defined for a specific action, can be rendered as a modal to display a question clearly, give the user multiple options, or block the agent loop until the user provides feedback. The other is observability. When an action is a typed tool, the harness receives structured arguments that it can log, trace and replay.